"Claude Cowork in an Hour: Where do I start?" is an on-demand webinar from Anthropic that lasts one hour. During the session, the presenters run a few Claude Cowork tasks from start to finish so that viewers can watch each one through to its result. Anthropic lists no prerequisites for the webinar and says that no setup is needed to follow it. The featured speakers are Matt Piccolella, from Product at Anthropic, and Amelia Pedone, from Customer Success at Anthropic.